The Zoom plugin's Meeting SDK Linux runbook, in Anthropic's knowledge-work-plugins repository, has a fifth check titled "Confirm Cleanup + Upgrade Posture". On cleanup, it says to leave the meeting and release SDK resources cleanly, and to remove listeners and subscriptions during component or app teardown. On upgrades, it says to re-check Zoom's quarterly version enforcement windows before release updates.